**Technical Indicators and Window Analytics in the Alpha Vantage MCP Server: A Comparison**

The Alpha Vantage MCP Server, available through the Claude marketplace, offers two families of quantitative tools. Its marketplace listing presents both as "ideal for backtesting and building trading strategies," where backtesting means checking a strategy against past data.

| | Technical indicators | Window analytics |
|---|---|---|
| Scope | 50+ indicators | Two modes, rolling and fixed-window |
| Coverage | RSI, MACD, moving averages, Bollinger Bands, VWAP and more | Volatility, correlation and performance metrics |
| Tool names | Include `AD`, `ADOSC`, `ADX`, `ADXR`, `APO`, `AROON`, `AROONOSC`, `ATR`, `BBANDS`, `BOP`, `CCI` and `CMO` | `ANALYTICS_SLIDING_WINDOW` and `ANALYTICS_FIXED_WINDOW` |

The two families differ in how they are organized. On the indicator side, the tool list carries many separate entries with short names such as `ATR` or `CCI`. On the analytics side there are two entries, and their names mark the type of window, sliding or fixed. A user who wants a named indicator such as Bollinger Bands looks to the first family, and a user who wants a volatility or correlation figure looks to the second.

Alongside both families, the server supplies price data itself. Real-time and historical prices, quotes and price history are available for any ticker, and the range takes in stocks, ETFs, mutual funds, options, forex, commodities and global indices. According to the listing, the Alpha Vantage MCP Server is licensed by major global exchanges for institutional-grade accuracy.